Homeowners talk to a renovation planner for weeks, so the app has the older discussion boiled down to a summary as the thread grows. On Claude Opus 5.6, one summary stops partway through the kitchen budget, and another never appears. The app sends `max_tokens` of 2,000 because its replies are brief.

The summarizing feature is compaction, which is in beta. Claude Opus 5.6 writes long compaction summaries, so a low `max_tokens` can leave one cut off or missing. Raise the limit on every request that can compact:

* At least 16,000 in general.
* At least 64,000 when effort is `xhigh` or `max`.

```json
{
  "model": "claude-opus-5-6",
  "max_tokens": 16000,
  "messages": [{ "role": "user", "content": "..." }]
}
```

The Java and PHP SDKs call the field `maxTokens`, and C# and Go call it `MaxTokens`.